# Troubleshooting: a legacy MCP server that handles only one request at a time

**Applies to:** the MCP Inspector on a legacy Streamable HTTP connection, that is, one using the Model Context Protocol as it was before the 2026-07-28 revision. `legacy` is the Inspector's default protocol era.

**Situation.** You want to inspect a server that cannot serve a second concurrent request.

**Cause of the conflict.** Once `initialize` is done, a legacy connection opens a standalone `GET` notification stream. Its job is to deliver notifications that are not tied to any particular request. A server limited to one request at a time has that stream to serve alongside whatever you send next.

**Fix.** Open **Server Settings** for the server and turn on **Suppress Notification Stream**. The Inspector then skips the standalone `GET` stream, which lets you inspect the server.

**If the option seems irrelevant.** Check the negotiated era in **Connection Info** or on the badge in the **Protocol** tab's Messages header. **Suppress Notification Stream** is a legacy-only option. A modern (2026-07-28) connection never opens the standalone stream, so there is nothing for the option to skip and it does not apply.

**Other legacy traffic to expect.** A legacy Streamable HTTP server may assign a session id, which travels in the `Mcp-Session-Id` header. When such a session exists, the client tears it down with an HTTP `DELETE`. That request is normal session teardown and is distinct from the `GET` notification stream. The session id is optional on a legacy connection, so not every legacy server assigns one.